The two-person team behind a public-library catalogue app has no senior colleague to read its changes. They want an assistant that takes on that role and can also ask for their test suite to be run.

One Claude Managed Agents agent covers both. `system` sets the role, and `tools` holds the built-in `agent_toolset_20260401` entry next to a `type: "custom"` tool that the team defines. In TypeScript:

```typescript
const agent = await client.beta.agents.create({
  name: "Code Reviewer",
  model: "claude-opus-5-6",
  system: "You are a senior code reviewer.",
  tools: [
    {
      type: "agent_toolset_20260401",
      default_config: { enabled: true, permission_policy: { type: "auto" } },
      configs: [
        { name: "web_fetch", enabled: false },
        { name: "web_search", enabled: false },
      ],
    },
    {
      type: "custom",
      name: "run_tests",
      description: "Run the test suite",
      input_schema: {
        type: "object",
        properties: { test_path: { type: "string", description: "Path to test file" } },
        required: ["test_path"],
      },
      permission_policy: { type: "auto" },
    },
  ],
});
```

Agents are persistent, so this call belongs in setup and the ID is reused for every session. Under `auto`, a call can pause for approval; an unattended run answers `deny`.